Step 2 of the import wizard in Claude Desktop on third-party (3P), called **Claude & Code**, lets a user add another folder that holds sessions, beyond those that the wizard's scan finds. A backup and a folder copied from another machine are typical examples. On Windows, the folder has to be on a local disk. The wizard can't import from a network share or a mapped network drive, so the user copies the folder to the computer first.